**Q: We issue the server certificate for our MCP tunnel ourselves and run several hosts. Who takes care of renewing it?**

You do, and you do it on every host. A Claude Enterprise MCP tunnel has two cases, depending on who issues the server certificate.

When the setup component issues it, the first Docker Compose host (the one set up first) renews it about every 60 days, and you copy the new files to the hosts added later. When you issue the certificate, as your team does, you renew your server certificate on each host that serves the tunnel. Include the first host and all added hosts in your renewal process.